Effort levels are accepted model by model on the Claude API, so a set of latency changes built on one model may carry an effort value that doesn't fit another. A measured latency search runs the same set across several model, effort and thinking configurations. On each one, it swaps in effort levels from that configuration's own accepted list. The setting reset in this way is per-message effort.